Preserved thinking on Claude Haiku 5.5 ties thinking blocks to the conversation history before them. A replayed thinking block is one that an application sends back to the Claude API as part of the conversation. If the application edits earlier turns, the replayed blocks become invalid. This is a breaking change for code written for Claude Haiku 4.5.